Search in the BiggerPockets plugin for Claude returns results that combine two kinds of matches: semantic matches, based on meaning, and keyword matches, based on the words themselves. Each result from BiggerPockets' forum discussions and blog articles carries four labels: its source, its title, its link, and a relevance score. The labels let a user follow any answer back to the original thread.